**Is there a Claude plugin that handles short links and tells me how many people clicked them?**

Yes. Linkly is a plugin listed in the Claude marketplace at claude.com/marketplace/plugins/linkly. Its listing describes three jobs: creating branded short links, tracking click analytics, and keeping the links in your docs healthy. The plugin is powered by the official Linkly MCP connector.

Two pieces come with it. One is the link-hygiene skill, which audits, shortens, and tracks the links in a document, README, or campaign. The other is the `/shorten` command, which shortens one or more URLs with Linkly. Click performance is checked through link-hygiene, which also uses Linkly analytics to find dead or underperforming links.